The rate of tasks turned into completed pull requests had more than doubled since launch, and over 4 in 5 tasks began automatically at the point of failure with no human needing to step in. The CircleCI case study reported both results, and it took the rising rate to mean the agent was getting better at knowing when it had enough confidence to propose a fix. The agent in question is Chunk, which CircleCI built with Claude.